Saving fresh instructions won't make them visible for every member. If someone was part of a domain claim, or began moving data from a personal account into an organization, that person may be among those who appear to have no instructions at all, including after later saves. This withholding began on January 5, 2027, and it happens in the Compliance API's user preferences endpoint, which is in beta.